Three identifiers go into every federated token exchange with the Claude API, and a fourth is sometimes required. Your organization ID is always sent. Your workspace ID joins it if the federation rule is enabled for more than one workspace, and leaving it out in that case makes the exchange fail. The remaining two belong to resources that the Connect workload wizard creates during Workload Identity Federation setup, so record them then: the service account's `svac_...` ID and the rule's `fdrl_...` ID.